**Removing a profile when an end customer leaves**

When an end customer closes their account, the application may want to get rid of the user profile it holds for that person in the Claude API. The way to do this has two steps. First, the application quits sending that profile's ID. Second, it makes an HTTP DELETE request to `/v1/user_profiles/{user_profile_id}`, filling in the ID of the profile. This operation is named Delete User Profile, and the Claude API reference lists it among its beta endpoints.